**Q: I typed the wrong figure in a thread with Claude and edited my Slack message to fix it. Does the edit overwrite what Claude has, so the old text is gone?**

The old text remains. Each time you edit a message in a Claude Tag thread, Claude receives a note showing what the message said before the edit and what it says now. Both versions become part of the session's transcript, the record of that working session. Editing therefore doesn't remove the earlier text from what Anthropic stores, even though you changed the message in Slack. An edit reaches Claude only as a note, so if you want it to act on the corrected figure, say so in a new reply in the thread.